**One version to read, one version to use**

Code meant for teaching and code meant for reuse pull in different directions, and merging them would clutter either the teaching version with generality or the reusable version with workshop-specific comments. The Python Claude Agent SDK workshop (`anthropics/agent-sdk-workshop`) therefore keeps two copies of its options-building pattern on purpose. Accepting any config module, validating it and turning categories into tool names is the job of `_build_options()` in `02-breakouts/_shared/agent_base.py`. Readability, through inline toggles, heavy commenting and little abstraction, belongs to `build_options()` in `01-guided-demo/agent.py`.